**Can agents built on Anthropic's Financial Analysis Solution get market data, or do we have to write the API plumbing ourselves?**

You don't need custom API development for the market data sets it already connects to. Anthropic's Financial Analysis Solution (FAS), a foundation that financial institutions can use to build AI agents for financial services, includes a market intelligence category of integrations. It has direct connections to FactSet, S&P Capital IQ and other data sets. Through those connections, an agent can reach real-time market data, corporate fundamentals and historical analytics.